Noor consults for several companies and keeps one client's AWS files in a project folder, apart from her usual setup. She has been copying those files back and forth so that Claude Code on Amazon Bedrock would pick up the right account's settings.

Three environment variables remove the copying. The active AWS profile for Claude Code is the one that `AWS_PROFILE` names. If that variable is unset, the profile called `default` is active. When the files sit in non-default locations, `AWS_SHARED_CREDENTIALS_FILE` points at the shared credentials file and `AWS_CONFIG_FILE` points at the shared config file. In Bash or Zsh, with Noor's own names and paths:

```bash
export AWS_PROFILE=client-a
export AWS_SHARED_CREDENTIALS_FILE=/work/client-a/credentials
export AWS_CONFIG_FILE=/work/client-a/config
```

If neither `AWS_REGION` nor `AWS_DEFAULT_REGION` supplies a region, Claude Code reads `region` from that active profile, checking the credentials file before the config file.